Four moments in working with Claude each have a matching hook in the Hookify guardrail plugin. When a prompt is submitted, the hook that runs is UserPromptSubmit. Ahead of a tool call it is PreToolUse, and once a tool call is over it is PostToolUse. At the point where Claude finishes responding, the hook named Stop runs.